Amira, Amira Learning's AI reading tutor, excelled for years at teaching foundational word recognition skills, according to Anthropic's case study. Opportunities remained to improve its instruction and tutoring in two areas: comprehension, meaning understanding meaning, making inferences and connecting ideas, and knowledge building through reading. Ran Liu, Chief AI Scientist at Amira, described the opening this way: "When LLMs emerged, we saw an opportunity to expand our AI capabilities to teach reading comprehension in a dynamic and natural way, just like an expert human tutor would."